Taking an agent from nothing to a production-ready deployment, and then debugging and monitoring it live in the developer console, is the stated plan of one Code with Claude session. The format is hands-on, so the people attending do the building themselves. The product that they build with is Claude Managed Agents, and claude.com describes the session as "a hands-on build session for Claude Managed Agents."